On claude.ai, the network access of an Agent Skill comes from user or admin settings. Those settings can leave the Skill with full access, partial access or none. A Skill packages instructions, metadata and optional resources such as scripts, so one whose scripts contact the internet depends on how the settings are configured. The support article "Create and edit files with Claude" gives more detail.